A developer running a math tutoring app is used to assigning the model a fixed allowance of reasoning tokens per problem. He also wants to display the complete, word-for-word reasoning beside each answer. He is considering Claude Fable 5 or Claude Mythos 5 for the next release.

Both parts of that design need to change. Claude Fable 5 and Claude Mythos 5 support adaptive thinking only, and they have no extended thinking budgets, so the fixed per-problem allowance has no counterpart on either model. Their thinking output is summarized-only, so the app's reasoning panel can show a summary and cannot show a full transcript. For balancing intelligence, latency, and cost on Claude Fable 5, the primary control is the effort setting: `high` is the recommended default for most tasks, with `medium` or `low` for routine work.